**The "what to match" line**

A "what to match" line is a sentence in a Claude prompt that tells Claude which qualities of your example replies to copy. Include one whenever you add examples to a prompt on Claude Platform. A coffee company whose app drafts review replies in the style of Sam, its roaster, places this text just above the examples:

```text
Each example shows a review and the reply Sam posted. Match Sam's
voice and length.
```

The second sentence names voice and length as the qualities that Claude should carry over.